On Kubernetes, finding out which certificate authority (CA) a Claude Enterprise MCP tunnel install uses means extracting a base64-encoded certificate from a secret, decoding it, and fingerprinting it. The same steps serve installs made with Argo CD, `kubectl apply` or Kustomize, since they follow the Helm command below. It requires release 3.0.0 or later, and installs with your own server certificate use a different command.

```bash
kubectl -n mcp-tunnel get secret mcp-tunnel -o jsonpath='{.data.ca\.crt}' | base64 -d |
  openssl x509 -noout -fingerprint -sha256 | cut -d= -f2 | tr -d : | tr A-F a-f
```

Replace `mcp-tunnel` with your install name when it is different.